**I'm new to Claude plugins and thinking about adding ActVox. What pieces come with it?**

Besides its connector to api.actvox.com, the ActVox plugin for Claude includes three kinds of pieces. There are four skills: actvox, actvox-document, actvox-html-page and actvox-team-setup. Each is described by the situation it is meant for, such as saving a report as an ActVox page. Next come three slash commands, whose names begin with a slash: /actvox-inbox, /actvox-setup and /actvox-status. The last piece is actvox-worker, which works a single ActVox assignment or @mention that you named. All of them concern a shared ActVox workspace that Claude reads and updates with the permissions you grant at sign-in.